So that its commands work the way the user works and not the way a generic template does, Anthropic's `regulatory-legal` plugin reads a plain-text configuration file each time it is used. That file records the regulators being watched, the user's own meaning of "material" and the location of the user's policies, and any of these entries can be revised afterward. The setup skill that gathers the answers and writes the file, found in the `claude-for-legal` repository, is run like this:

```
/regulatory-legal:cold-start-interview
```